Before approving a junior developer's Zoom integration for a conference-organizing company, Hannah wants a short checklist for how the app handles its credentials.

The token lifecycle guide in the OAuth skill of the partner-built Zoom plugin, found in Anthropic's knowledge-work-plugins repository, gives five best practices for Zoom tokens:

1. Cache S2S tokens, rather than requesting a new one on every API call. S2S OAuth is a flow with no refresh token.
2. Refresh before expiration, with a 5-minute buffer, instead of waiting for a 401 error.
3. Always save the new refresh token, because each refresh invalidates the old one.
4. Encrypt tokens at rest rather than storing them in plain text.
5. Handle revocation gracefully by detecting revoked tokens and prompting the user to re-authorize.

Hannah can check the pull request against each of the five.